**Worked example: sorting the Orion by Gravity tools by verb**

The Claude marketplace listing for the Orion by Gravity plugin names 21 tools, the operations that the plugin provides to Claude. Each name starts with a verb, so sorting by that verb shows how the set is built and gives a check on the count.

*Step 1: names that begin with `list_`.* There are seven: `list_projects`, `list_conversations`, `list_artifacts`, `list_users`, `list_metrics`, `list_workflows` and `list_recommendations`.

*Step 2: names that begin with `get_`.* This is the largest group, with eight. Three concern metrics (`get_metric`, `get_metric_results`, `get_metric_insights`) and two concern workflows (`get_workflow`, `get_workflow_results`). The other three are `get_artifact`, `get_company` and `get_conversation_history`.

*Step 3: verbs that appear once.* Six tools remain: `search_wiki`, `ask_orion`, `create_conversation`, `execute_metric`, `run_workflow` and `delete_artifact`.

*Step 4: check the total.* Seven plus eight plus six is 21.

Regrouping by noun recovers the subject families. Metrics have five tools: one from step 1, three from step 2, and `execute_metric` from step 3. Workflows have four: `list_workflows`, the two `get_` tools, and `run_workflow`. Artifacts have three, one from each step, ending with `delete_artifact`. Projects, users, recommendations, the wiki and the company each appear in exactly one tool name.